Removing a Claude Tag bundle from a channel takes away only that channel's additions. A bundle is a set of access Claude uses in Slack, and a channel also inherits bundles from two wider scopes: its workspace and **Slack**, the baseline for every connected workspace and channel. Those inherited bundles still apply in the channel after the removal, so Claude keeps whatever access they grant there.